**Getting a local file into the Claude API**

A developer who has a document on disk and wants to hand it to the Claude API sends it as a multipart form. The HTTP verb is POST, the path is `/v1/files`, and the header `Content-Type: multipart/form-data` marks the body as form-data. With curl, the form part is written `-F 'file=@/path/to/file'`. This operation is called Upload File, and the Claude API reference lists it among the beta Files methods.